Setting a session budget hands spend enforcement to the platform in Claude Managed Agents (beta). The budget is a hard dollar cap enforced at public list rates, and its amount is given in cents, so "500" means $5. The platform prices the session's consumption continuously. Once the list cost reaches the cap, each thread is paused before its next model request. Use this mechanism instead of polling usage and stopping the session from your own code.